**A phase opened but spawned nobody. Normal?**

*Watching a dynamic workflow run in Claude Managed Agents (beta). One phase was open and no thread got created. Also, Tuesday's and Wednesday's answers disagree.*

Both observations are reasons to read the workflow the agent wrote. No thread being created while a phase is open is one sign, and in the workflow you'd look for a phase that depends on a list that can be empty. Results that differ from run to run are another sign. A third good moment is the first run after you change the agent's system prompt. Reading takes a paid turn in the session once the work is done, and the printout is the agent's copy. Each run has its own workflow, so Tuesday's and Wednesday's are separate reads.